**I ran `ant beta:agents create` and expected the new agent in `claude-lock.json`. Why isn't it there?**

That lockfile belongs to `ant apply`, the command that syncs Managed Agents resource files from your repo. It records IDs under `resources`, where each key is the file's path exactly as the plan prints it:

```sh
AGENT_ID=$(jq -r '.resources["./agents/summarizer.md"].id' claude-lock.json)
```

One-off provisioning works differently. With `ant beta:agents create <<'YAML'` and `ant beta:agents update --agent-id ... --version N`, keeping track of the IDs is your job, so save the ID yourself.

Be careful about switching methods later. `ant apply` cannot adopt an agent made with `ant beta:agents create`, and a file describing that agent creates a second one.